**If a connector is in the Anthropic Directory, Anthropic has already audited its security, right? So I can skip vetting it before approving it for Claude Code?**

No, a listing is not a security audit. Anthropic reviews connectors against its listing criteria before adding them to the Anthropic Directory (https://claude.ai/directory), but it doesn't security-audit or manage any MCP (Model Context Protocol) server. That applies to listed servers as much as unlisted ones.

Evaluate a server yourself before you approve it for your organization. Claude Code lets anyone connect any MCP server by default, so the administrator decides what is allowed. You can enforce that decision by filtering servers with `allowedMcpServers` and `deniedMcpServers`, or by deploying a fixed set in a `managed-mcp.json` file.